The office manager of a solar installation firm added her own fields to HubSpot deals, one for roof type and one for permit status. She also decides who handles each job and when it advances. Will an automated tidy-up disturb any of that?

It shouldn't, if the tidy-up is the cleanup path of the `crm-autopilot` skill in Anthropic's Small Business plugin. The skill's reference file, `hubspot-fields.md`, gives a firm instruction: never write `dealstage`, `pipeline`, `hubspot_owner_id`, or any custom property during cleanup. Its stated reason is that those are owner-managed.

Her roof type and permit status fields count as custom properties, so they fall under the ban along with the stage, the pipeline and the owner. The deal changes the skill can make during cleanup are limited to `hs_next_step`, `closedate`, `amount` and contact associations, each written only with approval.